**`The existing file is too large to overwrite (1GB limit)` and `File is too large to edit`**

Both of these Claude Code errors say that a file's size is stopping a change. The first concerns overwriting an existing file and states a 1GB limit. The second concerns editing. In either case, ask Claude to change the file with a shell command. The messages and the fix hold across the Claude Code CLI, the Desktop app and cloud sessions.